**Q: Elicitation over SSE worked on my single MCP server, but behind a load balancer the tool call just waits after the user answers. Why?**

The Model Context Protocol proposal SEP-2322 (Multi Round-Trip Requests, created 2026-02-03) describes this difficulty. In SSE-based elicitation the client sends its elicitation response as a separate request, and the load balancer chooses an instance for it completely independently of the original tool call. The tool call may have gone to server instance A, which holds memory and waits, while the response lands on server instance B. A is waiting, but B has the data. Instance A must somehow discover the response delivered to B, and that step requires some sort of statefulness on the server side.